Before adding on-the-fly instructions to a real-estate listing writer, a developer needs to check whether the model ID in the app's config can take a system-role message in the middle of a chat.

The feature is called mid-conversation system messages: a `{"role": "system"}` message appended to `messages` in the Messages API, which leaves the cached prefix unchanged. These models support it:

- **Fable:** `claude-fable-5-2`, `claude-fable-5-1`, `claude-fable-5`
- **Mythos:** `claude-mythos-5-2`, `claude-mythos-5-1`, `claude-mythos-5`
- **Opus:** `claude-opus-5-6`, `claude-opus-5-5`, `claude-opus-5`, `claude-opus-4-8`
- **Sonnet:** `claude-sonnet-5-6`, `claude-sonnet-5-5`
- **Haiku:** `claude-haiku-5-5`

If the configured model does not support the feature, two options remain. The developer can migrate to a supported model, or can put the instructions in the top-level `system` field. With the second option, editing that field mid-session invalidates the prompt cache for everything after it.